**Q: Can Claude Enterprise analytics tell me whether connector tools are just looking things up or changing data?**

The beta Get Connector Usage endpoint (`GET /v1/organizations/analytics/connectors`, `read:analytics` scope) sorts connector tool calls by their trusted read-only annotation. Each call recorded on a classified surface, meaning a product where this classification has started, lands in exactly one bucket:

- `read_call_count`: the annotation marked the call read-only
- `write_call_count`: the annotation marked it not read-only
- `unclassified_call_count`: there was no trusted annotation

Together the three sum to the day's classified calls. All three count calls, not distinct users, so ten calls from one person add ten. They are null when the read/write split is not enabled for your organization or the day predates 2026-05-29.